A founder of a four-person logistics software company does her own selling. She drafts emails and plans her week in a Claude chat, and she wants the facts about possible business customers to be available in that same conversation.

Vibe Prospecting is a plugin listed in the Claude marketplace that addresses this. It brings B2B data, meaning business-to-business data about companies and the professionals who work at them, into a Claude chat. Its listing describes what the data is for: creating lead lists, researching companies, personalizing outreach, "and more."

To get it, she opens the Vibe Prospecting page at claude.com/marketplace/plugins/vibe-prospecting-connector and selects "Add to Claude." With the plugin added, she can build a list of leads, look into the companies on it and tailor her messages inside the chat.